In Claude prompt caching, a cache read does two jobs. It serves a stored prompt prefix at a reduced input price, and it also resets that entry's expiry timer. The reset carries no additional charge. It applies to both time-to-live (TTL) settings on the Claude API, the default 5-minute lifetime and the 1-hour lifetime:

```json
"cache_control": {"type": "ephemeral"}              // 5-minute TTL (default)
"cache_control": {"type": "ephemeral", "ttl": "1h"} // 1-hour TTL
```